A penetration-testing report generator uses `claude-haiku-5-5` for short summaries and `claude-opus-5-6` for full write-ups. Its author added handling for declined requests only on the Opus path and asks whether the smaller model needs it too.

It does. On Claude Platform, a refusal is a normal response with `stop_reason` set to `refusal`, and fallback resends the request to another model. The supported models for refusals and fallback are:

- `claude-fable-5-2`, `claude-fable-5-1`, `claude-fable-5`
- `claude-mythos-5-2`, `claude-mythos-5-1`, `claude-mythos-5`
- `claude-opus-5-6`, `claude-opus-5-5`, `claude-opus-5`
- `claude-sonnet-5-6`, `claude-sonnet-5-5`
- `claude-haiku-5-5`

Both of the generator's models are on the list, so both paths should check `stop_reason` before reading content. The list isn't a promise that any model can be any other's fallback: server-side fallback, which is in beta, lets a developer name only permitted models.